**Nano Banana 2: recommended uses in QuickDesign**

Nano Banana 2 (Gemini 2.5 Flash Image) is recommended by the QuickDesign skill, in the `quickdesign` plugin of anthropics/claude-plugins-community, for several kinds of image work. One is an avatar holding or wearing a product with pixel-faithful product detail, built from multiple references: the avatar, the product side and the product top. Another is an angle change or a state change, such as an empty mouth where the original had a full one, or glasses taken off. The skill also lists products on a white background, lifestyle composites and brand-kit-styled images.